Anyone looking for the license terms that apply to contributions to the Anthropic SDK for Rust, the library for reaching the Claude API from Rust, will find them in an agreement made with Anthropic, PBC, the project's owner and manager. Its terms use "the Company" as shorthand for Anthropic, PBC. The document is version 2.2 of the Individual Contributor License Agreement, stored as CLA.md in the anthropics/anthropic-sdk-rust repository on GitHub.